**A missing label and a European host**

An IT administrator at a software company in Lisbon has two chores. His internal guide mentions a Claude Code admin setting called "Web", which he can no longer find. His support team also uses Pylon on its EU host and wants Claude Tag pointed there.

The Claude Code 2.1.277 changelog covers both. For Claude Code on the web, the admin setting labeled "Web" was renamed "Cloud sessions". The redundant read-only Mobile row beneath it was removed, so his guide should drop that row along with the old name.

For Claude Tag, the Pylon credential preset in access bundles was changed so admins can point it at Pylon's EU host. He uses that preset in the team's access bundle and directs it to the EU host.